**Checking which verification programs your account is in**

To find out from inside a Claude Code session whether your account belongs to a verification program such as the Cyber Verification Program, you can call up a read-only list of those programs. The command that shows it is `/access`. It works for users who have a Claude subscription and who run Claude Code v2.1.334 or a later release.